The founder of a freight brokerage has agents holding thousands of conversations, far more than he can read. He wants the system to get better over time and doesn't know where the fixes should come from.

Curative, the health insurer behind the provider-contracting agent Gwen, improves its system from outside the run, reviewing past work separately from the agent's live deals. Every few days, CEO Fred Turner gives Claude Code the same prompt, with three instructions: sample the last 10,000 runs, flag anything weird, and open a PR (a pull request, or proposed code change) to fix it.

Turner said this review is where progress originates: "The improvement loops come from running Claude Code over lots of historic conversations and asking how could this have gotten better." Gwen itself keeps no memory across deals.